**My requests have large tool definitions and barely any system prompt. I want to inject a rule mid-session without a cache miss. Does the breakpoint have to be on `system`?**

It doesn't. In the Claude Messages API, `cache_control` belongs on the last block that stays the same across requests. That can be the end of the top-level `system` field, the end of your tool definitions, or a stable point in the message history.

What matters for the new rule is order. Append it as a mid-conversation system message (a `role: "system"` entry in `messages`) after the breakpoint. Because it comes after the cached prefix, the prefix hash doesn't change and the cache still hits. Editing the top-level `system` field instead would invalidate the cache for everything that follows it.